# Gem or Bundler: comparing the two install routes for ruby-lsp

Claude Code's ruby-lsp plugin is a Ruby language server plugin published in Anthropic's claude-plugins-official repository. Its README offers two ways to install the language server: directly as a gem (a Ruby package), or through Bundler, the tool that installs the gems declared in a project's Gemfile.

| | Via gem | Via Bundler |
|---|---|---|
| Status in the README | Marked "recommended" | Listed second, with no such label |
| File to edit | None | The Gemfile |
| Line to add | None | `gem 'ruby-lsp', group: :development` |
| Command to run | `gem install ruby-lsp` | `bundle install` |

The commands differ in where the gem gets named. With the direct route, `gem install ruby-lsp` carries the name on the command line. With Bundler, `bundle install` names no gem at all, so the Gemfile entry has to be added first, and the README gives the steps in that order. The entry assigns `ruby-lsp` to the `:development` group.

A developer with no reason to prefer one method can follow the README's recommendation and install the gem directly. Someone who wants the server recorded in a project's Gemfile can take the Bundler route.

File support is stated once for the plugin, not per install route. The supported extensions are `.rb`, `.rake`, `.gemspec`, `.ru` and `.erb`.

For anything beyond these steps, the README sends readers to two outside references: the Ruby LSP website, shopify.github.io/ruby-lsp, and the Shopify/ruby-lsp repository on GitHub.